# How to prepare for a `/matter-intake` session

The `/matter-intake` skill, part of the litigation-legal plugin in anthropics/claude-for-legal, asks the same questions of every new matter. Gathering the following beforehand lets you answer five of its steps.

1. **Know how the matter reached you.** You will choose from `demand-letter`, `complaint-served`, `subpoena`, `regulator-inquiry`, `internal-report` or `pre-suit-threat`. Have the complaint, demand or subpoena ready to attach, or its path ready to share; the skill asks for it because the initiating document sharpens the intake.

2. **Collect outside counsel details.** Bring the firm name, the lead partner and the lead partner's email, which `/oc-status` uses to draft status requests. Note whether the engagement letter is `signed`, `pending` or `none`, and the authorized budget amount and who approved it. Expect a flag if the matter's risk is medium or higher and no firm is assigned.

3. **Identify the internal owners.** The skill takes stakeholders from the landscape part of the plugin's CLAUDE.md config file. Name a business lead, then add an HR partner for an employment matter, a comms contact where reputational risk exists, the CISO where data or cyber is involved, and anyone else.

4. **Check the legal hold.** If one has gone out, have its date, its scope and the list of custodians by name. The next refresh date defaults to six months from issuance and can be adjusted for the matter.

5. **List the key dates.** These are the response deadline (answer, objection or opposition), the next hearing or conference, the statute of limitations cutoff if one applies, and any regulatory deadlines.